**I passed `setting_sources=[]` in the Python Claude Agent SDK for tenant isolation. Is that everything needed to stop memory from loading?**

It covers only part of it. `setting_sources=[]` in Python, or `settingSources: []` in TypeScript, makes the Claude Agent SDK skip user, project and local settings. Auto memory, stored at `~/.claude/projects/<project>/memory/`, still loads into the system prompt whatever that option says. To turn it off in a container shared by several tenants, also set `CLAUDE_CODE_DISABLE_AUTO_MEMORY=1` through the `env` option:

```python
options = ClaudeAgentOptions(
    setting_sources=[],
    env={"CLAUDE_CODE_DISABLE_AUTO_MEMORY": "1"},
)
```

Some other inputs also load regardless of the settings option, and full isolation additionally calls for a per-tenant `cwd` and `CLAUDE_CONFIG_DIR`.